The fsi-strip-profile skill, from the investment-banking plugin in Anthropic's anthropics/financial-services repository, sets styling rules for company profile slides. Titles are left-aligned and in title case, not ALL CAPS. Fonts stay consistent everywhere, tables included. Brand guidelines are followed if provided. The slides use the company's brand colors, and Claude must research the actual colors via web search before creating slides, without guessing or assuming them.